# Troubleshooting: a Claude button lacks its styling or its logo

This entry applies to both buttons of Claude Platform OAuth (beta): the sign-in button and the Linked billing button.

**Symptom: the logo and words show, but not the button's look.** Check whether the page includes Anthropic's button CSS. Each sample's HTML needs it, since that CSS defines the `claude-button` class. Also confirm that the class is on the anchor element itself.

**Symptom: the logo is absent or looks wrong.** The logo is inline SVG inside the anchor, ahead of the words. Compare your element with the values that both samples use: `viewBox="0 0 24 24"`, `width="20"`, `height="20"` and `aria-hidden="true"` on the `svg`, and `fill="#D97757"` on the `path`. Make sure that the `d` attribute holds the complete path data.

For comparison, this is the sign-in button, with the path data abbreviated as `...`:

```html
<a class="claude-button" href="/auth/claude">
  <svg xmlns="http://www.w3.org/2000/svg" viewBox="0 0 24 24" width="20" height="20" aria-hidden="true">
    <path fill="#D97757" d="..."/>
  </svg>
  Sign in with Claude
</a>
```

**Symptom: one button works and the other does not.** Use the working one as a template. The Linked billing sample differs from the markup above in two places only: its `href` is `/claude/billing/link`, and its text is "Link your Claude organization". The anchor, the class and the logo are the same.